**Starting a fresh Ruby MCP server project**

*Q: Hi! I'm pretty new to Ruby and want to build the MCP weather server. What do I type to get an empty project going? I'm on a Mac, but my friend following along is on Windows.*

A: Make a directory, create a Gemfile with Bundler, add the `mcp` gem (the Model Context Protocol SDK for Ruby), and create the server file. On macOS or Linux:

```bash
mkdir weather
cd weather
bundle init
bundle add mcp
touch weather.rb
```

`bundle init` creates the Gemfile and `bundle add mcp` adds the SDK dependency. Your friend runs the same first four commands in Windows PowerShell and swaps the last one:

```powershell
new-item weather.rb
```

Both of you need Ruby 3.4 or higher and Ruby MCP SDK 1.6.0 or higher.